Late on a Friday, a support engineer at a staffing agency sees a nightly Zoom job fail with the message "does not contain scopes". She wants to know which part of the Zoom plugin for Claude is set up to handle an error like that.

In the partner-built Zoom plugin (Anthropic's knowledge-work-plugins repository), the `build-zoom-rest-api-app` skill declares a list of trigger phrases, and her error text is one of them. The list includes other error messages too: "invalid access token" and "access token is expired".

The rest of the list is API vocabulary, such as "rest api", "zoom api", "api create meeting", "/v2/meetings", "recordings api", "server-to-server oauth", "account_credentials", "webhook verification", "crc" and "download_url". Because the triggers cover both general terms and literal error strings, the exact message from her log is among the phrases tied to this Zoom REST API reference skill.